# Choosing the right request for your platform: removing a telemetry destination workspace

The beta Remove a Telemetry Destination Workspace operation takes one workspace off a telemetry destination's workspace list. The method is DELETE on every platform, and the URL ends with the same path. The host and the authentication depend on where the organization reaches Claude.

**If you call the Claude API directly,** use `api.anthropic.com` with your API key as a bearer token:

```bash
curl https://api.anthropic.com/v1/organizations/telemetry_destinations/$DESTINATION_ID/workspaces/$WORKSPACE_ID \
    -X DELETE \
    -H 'anthropic-version: 2026-10-21' \
    -H "Authorization: Bearer $ANTHROPIC_API_KEY"
```

**If you use Claude Platform on AWS,** sign the request with SigV4 using AWS credentials, send it to the regional host, and add the `anthropic-workspace-id` header:

```bash
curl https://aws-external-anthropic.$AWS_REGION.api.aws/v1/organizations/telemetry_destinations/$DESTINATION_ID/workspaces/$WORKSPACE_ID \
    -X DELETE \
    -H 'anthropic-version: 2026-10-21' \
    --aws-sigv4 "aws:amz:$AWS_REGION:aws-external-anthropic" \
    --user "$AWS_ACCESS_KEY_ID:$AWS_SECRET_ACCESS_KEY" \
    -H "x-amz-security-token: $AWS_SESSION_TOKEN" \
    -H "anthropic-workspace-id: $ANTHROPIC_AWS_WORKSPACE_ID"
```

**If you use Google Cloud (Anthropic managed),** send the request to `claude.googleapis.com` under your project, with an access token printed by `gcloud`:

```bash
curl https://claude.googleapis.com/v1/projects/$ANTHROPIC_GOOGLE_CLOUD_PROJECT/locations/global/claudeOrganization/invoke/v1/organizations/telemetry_destinations/$DESTINATION_ID/workspaces/$WORKSPACE_ID \
    -X DELETE \
    -H 'anthropic-version: 2026-10-21' \
    -H "Authorization: Bearer $(gcloud auth application-default print-access-token)"
```

All three requests fill in the same two path parameters, both strings. `$DESTINATION_ID` holds the destination's ID, which starts with `tdst_`, and `$WORKSPACE_ID` holds the ID of the workspace to remove, which starts with `wrkspc_`. On AWS, that path value is set separately from `$ANTHROPIC_AWS_WORKSPACE_ID`, which goes in a header.